Autonomous AI agents and large language models running in Claude, Cursor, ChatGPT or a custom Python/TypeScript environment are the intended users of an agent-ready financial data layer from viaNexus. The layer is delivered by the company's Model Context Protocol (MCP) server. The technology powering that server is viaNexus Agentic Service Technology, abbreviated vAST.